Once a bare-bones agent has run in Anthropic's agent-sdk-workshop, the way to grow it is a loop of one change followed by one run. The change might be a further tool category, a single sub-agent, or an extra paragraph in the prompt, but only one of these goes in per round. This incremental practice is what the Freeform breakout recommends, with each round ending in another run of:

```bash
./workshop breakout freeform
```